Tool definitions carried over from Claude Sonnet 5 could fail on Claude Sonnet 5.5 at its September 28, 2026 launch. A request that named Claude Sonnet 5, Claude Opus 4.7, or Claude Opus 4.8 as the advisor was rejected by the advisor tool. A computer use request was affected on two platforms, the Claude API and Claude Models on Google Cloud (Google managed), where Claude Sonnet 5.5 did not accept the earlier tool version `computer_20251124`.